**Inherited a Claude integration with no thinking settings at all. It works and the bill is fine, though replies could be quicker. Did the last dev skip a step?**

No step was skipped. By default on the Messages API, Claude thinks (reasons before answering) when a request calls for it, and the response omits the text of that thinking. If your app displays only the answers, and their quality and cost meet your needs, that default is the right setting and you can leave it alone. Speed is a separate matter with its own feature. When you want the same response written sooner, use fast mode on Claude Platform.